**`CLAUDE_PROJECT_DIR` and `disableAllHooks` in Claude Code**

`CLAUDE_PROJECT_DIR` is an environment variable that Claude Code added for hook commands in version 1.0.58, released on July 23, 2025. `disableAllHooks` is a setting rather than an environment variable, and it arrived later, in version 1.0.68 on August 4, 2025. Both relate to hooks, a Claude Code feature first released in version 1.0.38 on June 30, 2025.